# Design note: an internal form for changing workspace roles

**Goal.** Our operations team wants a small form that changes a colleague's role in a Workspace. Behind the form is Update Workspace Member, a beta organization endpoint of the Claude API.

**Input: a fixed menu.** The request body carries `workspace_role`, the new workspace role for the User. Its type is `BetaWorkspaceRole`, which admits exactly five strings:

- `"workspace_admin"`
- `"workspace_billing"`
- `"workspace_developer"`
- `"workspace_restricted_developer"`
- `"workspace_user"`

The form will offer these five as a drop-down menu instead of a free-text box, so that a typo or a shortened name such as `"admin"` never reaches the API. Two of the values look alike, `"workspace_developer"` and `"workspace_restricted_developer"`, so the menu will show each string in full.

**Failures: three branches.** Update Workspace Member places its own error codes in the response body at `error.details.error_code`. The form will read that field and branch as follows:

1. The code `workspace_member_limit_exceeded`, which arrives with HTTP status 400, gets its own message that quotes the code.
2. The code `sandbox_egress_restricted`, which arrives with HTTP status 403, gets a second message that quotes the code.
3. Everything else goes to a fallback that shows the HTTP status. This branch is needed because the endpoint, like any Claude API method, can also return the general HTTP errors.

We branch on the code rather than on the status alone because the code is the value that names the specific error.